A sole lawyer at a growing company handles customer deals and vendor deals alike. At setup she said she covers both, but only her selling positions are written down so far, and a batch of supplier contracts is coming.

Her case is one of two that the `--side` flag serves in the cold-start-interview skill of the commercial-legal plugin, in Anthropic's anthropics/claude-for-legal repository. The first case is a user who picked "both" at setup and wants to build the second side now. The second is a user who wants to rebuild one side without disturbing the other. The flag re-runs only the playbook section, which records contract positions, for the named side. She runs:

```
/commercial-legal:cold-start-interview --side purchasing
```

The skill tells Claude to leave her populated sales-side playbook untouched.